A drone survey firm adds Claude to one Slack channel per field site. Most sites go smoothly, but the request for a newly added workspace comes back `404`, although the developer has the channel open on screen.

The Claude Tag API, in beta for Claude Enterprise organizations, confirms four conditions before a Set Up Slack Channel request proceeds, and all four are checked in Slack. The channel must be in the workspace. It must not be archived. It must be visible to Claude's Slack app, which is a separate matter from being visible to the developer. And the workspace must have the app installed. If the organization owns the workspace through a Slack Enterprise Grid, the app must be installed on the Grid. These conditions are the first thing to check for a setup request's `404`, ahead of other causes such as a missing beta header.